Delivering all manga to everyone, and making sure creators receive proper returns for their work, is the stated goal behind one startup's effort to develop a more efficient translation process. The startup is Orange, which localizes manga with Claude, and the goal was voiced in Anthropic's case study by Rei Kuroda, Orange's VP of Studio Localization/Head of International Business.